While reviewing a Claude API integration, a developer may come across the terms "alias" and "pinned snapshot" and wonder how they relate to the model ID in the code, say `claude-sonnet-5` for Claude Sonnet 5. Claude Platform describes the workings of all three, model IDs, aliases, and pinned snapshots, in one place. That place is the "Model IDs and versioning" page, whose link is https://platform.claude.com/docs/en/about-claude/models/model-ids-and-versions.